A build engineer committed a claude.ai Project ID to her repository's `.claude/settings.json` so that everyone's Claude Code usage there is grouped together in the usage reports. On a newly provisioned machine, her scripted `claude -p` job in a fresh clone seems to disregard it.

Folder trust is the thing to check. Claude Code takes `attributionProject` from a repository's own settings files only if the repository's folder is trusted, or a folder above it is trusted and that trust covers it. For `claude -p` and SDK runs, the trust must already be in place, directly or through a parent folder; otherwise they don't read the key from the repository's files.

She fixes it by trusting the clone's folder, or a covering folder above it, before the job runs. The usual prerequisites still hold: Claude Code v2.1.305 or later, a Claude Enterprise plan and eligibility for Project tags.